**Leading a rollout: the argument of "Enterprise Readiness: A CISO's Guide to Deploying Claude"**

A security team that faces the arrival of AI can try to block it or can take charge of how it is introduced. Anthropic favors the second course in the description of its on-demand webinar "Enterprise Readiness: A CISO's Guide to Deploying Claude." The best teams, by the company's account, lead the rollout, and they have full visibility into who uses AI, what data it touches, and what agents can do.

Dor Fledel (Product at Anthropic) and Belinda Neal (Managing Director for Financial Services at Anthropic) walk the audience through what a successful enterprise rollout looks like. They speak both to organizations setting up Claude Enterprise for the first time and to those growing from chat into Claude Code and agentic workflows.

On the question of how successful rollouts scale, Anthropic points to the people who go first. Its claim is that the strongest rollouts start with an organization's innovators, and the webinar covers why the strongest programs run a scoped beta with internal early adopters.

Visibility comes up again when usage expands. Among the webinar's stated topics is how to make the move from chat to Claude Code without losing that visibility. A related topic, for organizations taking on agentic workflows, is how agentic work can be secured on a user's machine.